While tidying an old script that tests a public GitHub plugin marketplace for claude.ai, Dmitri notices the header `anthropic-beta: ce-plugins-2026-09-01` and wonders whether he can delete it.

He can, on one condition. The script calls Validate Plugin Marketplace Repository in the Plugins API, which accepts that beta header but does not require it. A request that leaves it out must send `anthropic-version`. This version of the call omits the beta header:

```bash
curl https://api.anthropic.com/v1/organizations/plugin_marketplaces/validate_repository \
    -H 'Content-Type: application/json' \
    -H 'anthropic-version: 2026-10-21' \
    -H "Authorization: Bearer $ANTHROPIC_API_KEY" \
    -d '{"repository_url": "https://github.com/example-org/example-marketplace"}'
```

Keeping the beta header is equally acceptable. Either way, the credential is an Admin API key with the `read:plugins` or `write:plugins` scope. The organization must be on Claude Enterprise, since the Plugins API excludes Claude Platform (Claude Console) organizations and organizations with HIPAA readiness enabled.